**Q: Before I tell my team to try the terminal charts in Claude Code, I want to know who can actually use them. Which version, plans and operating systems are covered?**

Anthropic's November 20, 2026 changelog entry lists three conditions for easel, the mod built into Claude Code that draws terminal charts, and for the charts it draws. The version is Claude Code 2.1.330. The plans are Pro and Max, along with eligible Team and Enterprise plans. The operating systems are macOS and Linux. The word "eligible" is attached to Team and Enterprise, so if your team is on one of those two plans, availability depends on the plan being eligible.